**Q: Our tag key is set to accept any value, so surely the Claude API can't reject a particular one? I'm seeing `tag_value_archived` anyway.**

It can reject one. The project tag error `tag_value_archived` (HTTP status 400) means the tag key accepts any value except the archived values on its list, and the value you submitted is one of those archived values. Only a project that already has that value can keep it, so it cannot be given to a project that lacks it. The fix is to use another value. In the Claude API's beta Project Tag Keys reference, the matching `details` type is `BetaTagValueArchivedErrorDetails`, which carries `error_code: "tag_value_archived"`.